Fatima develops a Model Context Protocol (MCP) client. Some users leave an optional tool argument blank, and her workaround has been to send the matching header with an empty string or the word "null".

SEP-2243, the MCP proposal created 2026-02-04 for HTTP headers on the Streamable HTTP transport, calls for sending nothing. A tool parameter marked with `x-mcp-header` in its schema is mirrored into an `Mcp-Param-{Name}` header when it has a value. In two cases the client MUST omit the header and the server MUST NOT expect it: when the parameter's value is `null`, and when the parameter is not in the arguments at all.

For a tool whose `priority` property carries `"x-mcp-header": "Priority"`, a call without `priority` therefore has no `Mcp-Param-Priority` header. Fatima removes her placeholder. The SEP's status is Final and it is preserved as history, with the current specification as the authority.